**Arranging scattered files before an upload**

A museum's digital producer, Yuki, has material for writing exhibit labels spread around her laptop. A glossary sits in one folder, sample labels sit in another, and the main instructions are buried two levels down in a subfolder. She wants to hand the whole collection to the Claude API as one package.

That package is a Skill, created with `POST /v1/skills`, and the endpoint has two layout rules for the files sent in its `files[]` parameter. All of the files must be in the same top-level directory, and a file named SKILL.md must be included at the root of that directory. Yuki gathers everything under a single folder and moves her main instructions up to its root as SKILL.md:

```text
exhibit-labels/
  SKILL.md
  glossary.md
  sample-labels.md
```

A SKILL.md left in a subfolder would not meet the rule.